A solar installer's quoting assistant runs a roof-shading simulation that takes several minutes. The developer built it on Anthropic's sample Python loop for async tools on the Claude Messages API, where the app answers a slow tool call with `status: "running"` and sends the outcome later. The demo works, and sales staff want it next week.

The sample is short on purpose, so the developer should plan for five gaps:

- It has no progress updates while the simulation runs.
- It takes one user message at the start and none after that.
- It doesn't recover once the SDK's retries are used up. The loop ends and the running work is stopped.
- It has no cases for server tools, the MCP connector or programmatic tool calling.
- It includes neither the `thinking` parameter nor `fallbacks`.

Whichever of these the quoting assistant needs has to be written by hand.